Controlling thinking depth on Claude Opus 5.5 is the job of the effort parameter. There is no way to switch thinking off on this model. A request that tries `thinking: {"type": "disabled"}` fails with a 400 error, and one that sends `thinking: {"type": "enabled", ...}` fails with a 400 as well. When moving code to `claude-opus-5-5`, omit the `thinking` field and set effort instead.